**Claude API federation from Google Cloud: `subject_prefix` or `claims.sub`?**

Use `claims.sub`, and never use `subject_prefix` for Google tokens. In Workload Identity Federation, the federation rule's `match` block states which identity tokens Anthropic accepts in exchange for a Claude API access token. Google's `sub` is the service account's numeric unique ID, so set the entire number as an exact match:

```json
"match": {
  "audience": "https://api.anthropic.com",
  "claims": {
    "sub": "104892101234567890123",
    "email": "inference-worker@my-project.iam.gserviceaccount.com"
  }
}
```

Prefix matching is unsafe here because those IDs share no stable prefix. With a trailing `*`, the rule would match arbitrary service accounts across every Google Cloud project.